# Reading the Yardi Virtuoso tool list: a comparison by name

The Claude marketplace carries a plugin called Yardi Virtuoso, whose tagline is "Real-time Yardi data & insights". Its listing says that it gives secure, real-time access through Claude to two things, Yardi data and Yardi tools. Under the heading "Tools", the listing names five entries, and their names fall into two groups.

| Group | Tool name | Prefix |
|---|---|---|
| Work orders | `rfm_connectai_create_work_order` | `rfm_connectai_` |
| Work orders | `rfm_connectai_search_work_orders` | `rfm_connectai_` |
| Work orders | `rfm_workorder_mark_work_order_as_complete` | `rfm_workorder_` |
| Autocomplete | `vn_mcpframework_get_autocomplete` | `vn_mcpframework_` |
| Autocomplete | `vn_mcpframework_list_autocomplete_types` | `vn_mcpframework_` |

Three of the five names begin with `rfm_` and mention work orders. Their wording refers to creating a work order, searching work orders and marking a work order as complete. Two of these share the prefix `rfm_connectai_`, while the third uses `rfm_workorder_`.

The remaining two names begin with `vn_mcpframework_` and mention autocomplete. One refers to getting an autocomplete and the other to listing autocomplete types.

Beside these names, the listing describes what users of Yardi Virtuoso can do in broader terms. It says that they can perform analysis, explore strategic scenarios and ask complex operational questions with no manual extraction of data, and it calls the Yardi data that grounds this work accurate and enterprise-grade.